**Which On-Call Kit routine comes with a cost warning?**

A frequently firing schedule spends agent tokens, so the On-Call Kit (anthropics/oncall-kit) leaves one of its standing channel routines for teams to choose deliberately and asks them to read the cost paragraph before pasting it in. That paragraph gives rough anchors, dependent on model and stack and meant to be measured during a pilot: about 2–5k tokens per full cycle and about 0.3k per early exit. The routine in question is number 6 in `templates/routines.md`, the opt-in weather report.